An `invalid_scope` error on a pushed authorization request in Claude Platform Linked billing (beta) can come from mixing old and new scopes. Suppose an older OAuth app requests `org:billing_attribution offline_access` in the hope of getting a refresh token: the request is refused. Adding `billing:attribution` next to the old scope is refused too. The rule behind both failures is that the deprecated scope, `org:billing_attribution`, must be sent alone.